**Could someone give me a concrete before-and-after? One of our employees has a personal Claude account and a work one. What changes for her work Gmail when we flip on the connector restriction?**

Assume her work email is on a domain that your Claude Enterprise organization has verified.

With "Restrict verified-domain connectors to your enterprise" off, she can sign in to Claude with her personal account and connect the Gmail account she uses for work. Company information then moves outside your organization's controls.

Once the setting is on, a new attempt to connect work Gmail from her personal Claude account is blocked. She can still connect it from her work Claude account, which keeps the information inside your controls. A connection she made before you enabled the setting stays connected.